Termination review triggers, high-risk flags, severance practice and jurisdiction rules for Anthropic's employment-legal plugin come from a configuration file, `~/.claude/plugins/config/claude-for-legal/employment-legal/CLAUDE.md`. Reading that file is the first instruction Claude receives when reviewing a dismissal. After that come a pass through the checklist with each high-risk flag checked, a determination of when final pay is due where the employee works, and, where relevant, severance and a release. This sequence is set out in the plugin's termination-review skill, run as `/termination-review`.